`kubectl get pods` with a JSONPath expression prints the connect token Secret that each pod of a Helm-installed Claude Enterprise MCP tunnel reads. The expression looks up the Secret reference of the `TUNNEL_TOKEN` environment variable:

```bash
kubectl -n mcp-tunnel get pods -l app.kubernetes.io/instance=mcp-tunnel,app.kubernetes.io/component=gateway \
  -o jsonpath='{..env[?(@.name=="TUNNEL_TOKEN")].valueFrom.secretKeyRef.name}'
```

Run it after switching the install to a new Secret. Go on with the token replacement only when the output contains the new Secret name and nothing else. For an install with another name, substitute it for `mcp-tunnel`.